Per-token prices tell only part of what a model upgrade saves. Between Claude Haiku 4.5 and Claude Haiku 5.5, token prices fell by up to 90%, while the token cost of Anthropic's 79 Claude Managed Agents tasks, run October 7, 2026, fell by about 75%. The shortfall came from the roughly 5% of Claude Haiku 5.5 requests with prompts over 100,000 tokens, which pay higher prices. The comparison uses list prices with 5-minute prompt caching and leaves out session runtime.